`AnthropicVertex` is the client that Python and TypeScript developers use to call Claude Models on Google Cloud (Google managed) with the Anthropic client SDK. The two languages obtain it differently. In Python it comes with the `vertex` extra of the `anthropic` package:

```bash
pip install -U "anthropic[vertex]"
```

TypeScript has a dedicated package for it, installed from npm:

```bash
npm install @anthropic-ai/vertex-sdk
```